**`kms:Decrypt` and the S3 actions that go with it**

`kms:Decrypt` on the bucket's key is one of three permissions for reading Transcripts and Safety Cases in an Amazon S3 bucket used for Enterprise Frontier Safeguards (EFS, in beta) customer-owned storage. The other two are:

- `s3:GetObject` under `transcripts/`, `review-cases/`, `review-responses/`, `review-summaries/`, and `review-notices/`
- `s3:ListBucket` on the bucket, with an `s3:prefix` condition that limits it to those prefixes

Add all three to your own users' IAM policies, and don't grant S3 access to any other prefix. The resources that the setup file creates stay as they are.